The developer of a chat application that connects to Model Context Protocol (MCP) servers is picking a validation library. His favorite handles only JSON Schema draft-07, and he planned to run every incoming schema through it.

That plan falls short of what SEP-1613, created on 2025-10-06, asks of MCP clients. A client MUST support at least JSON Schema 2020-12, so a library limited to draft-07 is insufficient on its own. A client also MUST validate each schema according to its dialect: the version named in the schema's `$schema` field if there is one, or the 2020-12 default if there is not. He chooses a library with 2020-12 support and makes the app read `$schema` before validating. SEP-1613 preserves the design as accepted, and the current MCP specification and changelog state what clients must do now.